# Code review: a Python summary of workspace spend limit changes

The function under review takes one parsed page from the Claude Compliance API endpoint `GET /v1/compliance/activities` and prints each spend limit change.

```python
def summarize(page):
    for a in page["data"]:
        if a["type"] == "workspace_spend_limit_updated":
            print(a["workspace_id"], f"${a['previous_limit_usd']} -> ${a['limit_usd']}")
    return len(page["data"]) > 0
```

**Wrong unit.** The amounts are printed as dollars. On this activity, `limit_usd` (the threshold after the change) and `previous_limit_usd` (the threshold before it) are counted in USD cents, whatever the suffix suggests. A value of 20000 means $200.

**Missing null handling.** Either amount can be absent or null, so direct indexing may raise an error or print `$None`.

**Optional descriptive fields.** `workspace_id` may be missing or null too. The same holds for `tagged_spend_limit_id`, `limit_action`, `organization_id` and `organization_uuid`, which are optional strings that allow null. `created_at` is an optional string.

**Wrong end-of-feed test.** The return value should come from `has_more`, the top-level boolean that defaults to `false`. It accompanies `data`, `first_id` and `last_id` (the two IDs are strings or null), and all four are optional. Because a page can be short while `has_more` is `true`, the size of `data` is no guide.

The revised version:

```python
def dollars(cents):
    return "unknown" if cents is None else f"${cents / 100:.2f}"

def summarize(page):
    for a in page.get("data", []):
        if a.get("type") == "workspace_spend_limit_updated":
            print(
                a.get("created_at"),
                a.get("workspace_id"),
                dollars(a.get("previous_limit_usd")),
                "->",
                dollars(a.get("limit_usd")),
            )
    return page.get("has_more", False)
```